**Is Anthropic's terminal tool for the Claude API called `anthropic`? That's what I'd guess from the repo name, and I can't tell how its commands are laid out.**

The executable is named `ant`, even though the GitHub repository is anthropics/anthropic-cli. It is Anthropic's command-line interface (CLI) for reaching the Claude API from a terminal.

The layout mirrors the API: every API resource is exposed as its own subcommand. The Messages API, for example, is reached through `ant messages create`:

```bash
ant messages create \
  --model claude-opus-5-6 \
  --max-tokens 1024 \
  --message '{role: user, content: "Name three prime numbers"}'
```

That command works once `ant` is installed and authenticated, for instance with `ant auth login`.